**Q: I heard anything date-dependent is banned from Agent Skills, no exceptions. Does my note about a superseded method really have to go?**

The guidance is slightly looser than that. An Agent Skill should contain no time-sensitive information, with a single exception: such content is acceptable inside an "old patterns" section. Your note can stay if it moves there.

```markdown
## Old patterns

Notes on the superseded export method go here.
```

Outside that section, leave time-sensitive material out of the Skill. When you review `SKILL.md`, the Skill's main file, before sharing, treat each time-sensitive statement as having two possible outcomes: it is relocated under "old patterns," or it is deleted.